Chats, projects, users, files, activity, and session transcripts can all be pulled from Anthropic when a Claude Enterprise organization wants to review them or export them. The retrieval looks back at what has already occurred, and it is meant for security, legal, and compliance teams. The feature that returns these six categories for audit and export is the Compliance API.